**Getting an ID from someone who works in the project**

To tag a claude.ai project in the new projects experience, you can ask anyone who is able to open it for the ID. Such a project is a single ongoing conversation where Claude coordinates related work. The person takes the text in the URL that follows `/project/` and drops the question mark and everything after it, if there is one. The result is the project's `chan_` ID, ready for the beta Admin API for Claude Enterprise project tags.